**The `memory_store` session resource**

`memory_store` is the resource type that attaches a memory store, a collection of text documents persisting across sessions, to a Claude Managed Agents session. The entry goes in the session's `resources[]` array, and it can be added only when the session is created.

```
{type:"memory_store", memory_store_id, access, instructions}
```

The `access` field accepts `read_write`, which is the default, or `read_only`. The `instructions` field holds at most 4096 characters.